Tool search and Skills address the same scaling problem in Claude API agents: both keep the fixed context small and load detail on demand. They differ in what they load. Tool search lets Claude search a large tool set and bring in only the relevant tool schemas. Skills let Claude read task-specific instructions from a skill's `SKILL.md` file when the task calls for them.